The dcf-model skill in Anthropic's financial-services repository, which builds Discounted Cash Flow valuation models, picks its tooling by environment. Inside Excel, in the Office Add-in environment, it tells Claude to use Office JS directly and not Python/openpyxl:

```js
range.formulas = [["=D19*(1+$B$8)"]]
```

Styling goes through `range.format.*`, and derived cells are set with `.formulas`, never `.values`. No separate recalculation step is needed there, because Excel calculates natively. For a standalone .xlsx file with no live Excel session, the skill instead calls for Python with the openpyxl library and a run of `recalc.py` before delivery.